The AWS Serverless plugin in the Claude plugin marketplace contains three specialized skills. The core one is the AWS Lambda skill, for serverless development across the full lifecycle. The AWS Serverless Deployment skill deals with infrastructure code, local testing and production deployment. The AWS Lambda Durable Functions skill is for resilient, long-running applications made of multiple steps.